**Q: I've heard each sales rep can get Claude's email drafts to sound like them personally, instead of everyone sharing one voice. True?**

Yes, according to John Albert, a business development rep at Anthropic. His August 7, 2026 article on how Anthropic's business development team uses Claude suggests that each rep can have Claude learn their writing style, so that drafts arrive sounding like the sender. On his team, each rep creates a writing-style profile with a voice skill that reads through documents, messages and emails the rep has written. The team's inbox skill then uses that profile when it drafts replies for the rep.